# Design note: tracking resolved versions in an agent inventory

**Context.** Our inventory records what each Claude Managed Agents agent depends on. The data comes from the agent object that `POST /v1/agents` returns. That endpoint is in beta and takes `managed-agents-2026-04-01` in the `anthropic-beta` header. Several parts of the object are resolved references, and their version types differ.

**Coordinator rosters.** When `multiagent.type` is `"coordinator"`, the `agents` array lists what the coordinator can call on. Entries of `type: "agent"` pair an `id` with an integer `version` and may be spawned as session threads. Entries of `type: "advisor"` instead give a `model` that the primary thread of the session may consult mid-turn, so the inventory stores the model ID for those rows.

**Workflow plans.** When `multiagent.type` is `"multiagent_20261001"`, the `workflows` member determines whether the agent may start workflow runs. If enabled, its `predefined_agents` are saved agents that the plan of a run can use, each resolved to one version. Its `inline_agents` field says whether a plan may also define inline agents. Those are not saved, so we record only whether they are allowed.

**Skills.** Items in `skills` have a `skill_id` and a `version` that is a string, unlike the numeric agent version. We keep the `type` too: `"anthropic"` for Anthropic-managed skills and `"custom"` for user-created ones.

**MCP servers.** Items in `mcp_servers` consist of `type: "url"`, `name` and `url`, and we store the name and URL.

**Decision.** Agent versions go in an integer column and skill versions in a text column.